A build administrator at a publishing firm, Svetlana, wants a firm rule for Claude Code: it may read the project, it may use the short list of tools she has already signed off on, and anything else should get an immediate no with no question raised.

That rule describes Don't ask, one of Claude Code's six permission modes, the settings that decide what Claude runs without approval. Don't ask runs what needs no approval in Manual mode, such as file reads inside the working directories, plus the tools that the user pre-approved. Anything that would otherwise prompt is auto-denied. Since an action that needs approval is refused rather than held for her answer, Svetlana should pre-approve the tools that the job requires before starting a run in Don't ask.